**Q: In phase 1 of "How We Claude Code", Claude is supposed to sort out who the app is for before getting into features, right?**

Yes, that is the order the prompt requests. The phase 1 exploration prompt of the "How We Claude Code" workshop, in Anthropic's anthropics/cwc-workshops repository on GitHub, asks Claude to work in two steps. The first is a brainstorm with the user about who the audience for a bill-splitting app is. The second is an in-depth interview of the user about what to build. The wording makes the sequence explicit: "brainstorm with me on who the audience is, and then interview me in-depth". The audience discussion therefore comes before the interview, and the interview leads to a spec. The workshop is a sample that is not maintained and does not accept contributions.